# Troubleshooting: missing or unexpected fields in TypeScript Agent SDK responses

**`reloadPlugins({ holdOnCacheImpact: true })` applied the reload, and `held` is missing.**
The option is meant to hold a plugin reload that would invalidate the conversation's prompt cache, and it requires Agent SDK v0.3.268 or later. Check which Claude Code executable is running. One older than v2.1.268, such as a binary chosen with `pathToClaudeCodeExecutable`, ignores the option, performs the reload and returns no `held`. A call that omits the option also returns no `held`.

**`held` is `true` and the plugins haven't changed.**
That result means the reload wasn't applied, and the returned collections show the session in its existing state. Call `reloadPlugins()` again without `holdOnCacheImpact` to apply it anyway. By contrast, `held: false` reports that no cache impact was found and the reload took effect.

**A `categories` row from `getContextUsage()` has an unknown `id`.**
`id` identifies one row of the context usage breakdown and requires Agent SDK v0.3.304 or later. A later Claude Code version can send values beyond those in your installed types. Treat such a value as absent. Use `id` to select one row and `kind` to group rows.

**An agent or skill entry has no `path`.**
On `agents` and `skills.skillFrontmatter` entries of `getContextUsage()` (Agent SDK v0.3.304 or later), `path` is the absolute path of the defining file on the machine where Claude Code runs. When no file defines the entry, the field is absent, as with an agent from the `agents` option or a skill built into Claude Code.

**`readFile()` returned `lossy: true`.**
The bytes read included invalid UTF-8. Repeat the read with `encoding: 'base64'`. The `lossy` field needs Claude Code v2.1.317 or later.